**TRY and Claude Enterprise: the stages of an adoption**

Anthropic's case study of TRY, a Norwegian advertising and marketing group, gives no dates, but the order of events can be followed in five stages.

**1. Experimentation.** Kaare Øystein Trædal, CCO at TRY, said that AI tools were already being tried out across the organization. TRY had recognized, in his words, "the need for a more structured, enterprise-wide approach."

**2. Evaluation.** Several AI solutions were assessed, and TRY selected Claude Enterprise. Compared with the other models it tested, TRY found the responses more nuanced, creative and trustworthy for client-facing work; the case study does not say which model versions were involved. Enterprise-grade security for confidential client information also counted, as did the ability to serve departments with different needs.

**3. Time savings.** After implementation, the case study reports, teams spent 30% less time on routine tasks and could turn to higher-value creative and strategic work.

**4. Spread of agents.** Adoption widened across teams, and employees created many specialized AI agents for creative, strategic and operational functions. Trædal said there were so many that the company needed to group them or introduce a naming convention so that people could find the right ones.

**5. Plans.** At the time of the case study, TRY envisioned deeper integration of Claude with other tools and platforms, custom AI agents for specialized workflows, and multimodal applications involving text, image and potentially audio. It was creating AI-powered service offerings for clients, developing educational resources to help clients handle AI implementation themselves, and expanding AI literacy programs across all teams.